Legal case research was the use described by a person Anthropic quoted when it announced the merger of Claude Cowork and chat on September 16, 2026. By his account, Claude could open his legal research database, pull and read all the cases, work out which further cases he might need, download them, and save them in a folder for him to review personally. The speaker was senior economist Andrew Keller.